**Briefing: the production figures on the morning-plant-pulse dashboard**

This briefing covers the lower part of the Today panel on the Operations Command Center, the dashboard produced by the morning-plant-pulse skill in Anthropic's Claude for Manufacturing plugin. The panel has eleven blocks, ordered as in the morning report of the daily-production-report skill. Safety lines and safety-flagged diagnosis records, blocked records, the freshness banner and today's actions occupy the first four positions. The seven below complete it.

**Output against plan** is broken out by line, cell and product, with variances. Provisional rows are marked, and the proposed normalizations are listed.

**OEE**, overall equipment effectiveness, is reported per asset or line. Availability, performance and quality each get a separate column, and the quality-convention line sits under the table.

**Downtime** is ranked twice, once by minutes and once by frequency. The `Other` share appears in neither ranking; it is stated as a finding of its own.

**Priced losses** name the source of the rate used. Every quantity left unpriced is listed together with the reason.

**Exceptions** each carry their commitment impact. A significant exception also gets one traced reschedule move, which the skill drafts and never applies.

**Data problems** form a numbered table with a count. Only classes 1 to 5 and class 8 go into it, and each finding shows two or three example rows.

**"Checked, nothing wrong"** closes the panel. It holds Class 6 records, one line each, placed after the data-problems table and left out of that table's count.